@mail.anthropic.com is the sender domain to look for when a requested Claude login email has not arrived. The user should check spam and junk folders for messages from it, check their server's quarantined emails, whitelist @mail.anthropic.com in their email settings, and try logging in again after a few minutes. People with business, government or .edu email addresses may need to contact their IT department to adjust email security settings.